A theater company's developer is adding a small label beside each stored value in an internal viewer of Claude's Slack configuration, saying where that value was set. His first idea is a hand-kept spreadsheet of who changed what level.

The Claude Tag API (beta, Claude Enterprise only) already returns this for Claude Tag, Claude's teammate role in Slack. An object's `sources` field names the level that each stored value comes from. For instructions stored on a channel, `sources.instructions` is a list:

```json
[{"type": "slack_channel", "slack_channel_id": "slch_011CZkZmRt4vNq8sHbYw2KdX"}]
```

A workspace object shows the matching entry for its own instructions:

```json
[{"type": "slack_workspace", "slack_workspace_id": "slws_011CZkZnWa7xPc3uJfZe5LgT"}]
```

The viewer can pick the label from `type`, then read `slack_channel_id` or `slack_workspace_id` accordingly.